Six `aws-external-anthropic` IAM actions manage storage destinations for Enterprise Frontier Safeguards (beta) on Claude Platform on AWS:

- `RegisterAccountExternalStorage` connects a storage destination.
- `ActivateAccountExternalStorage` runs **Test setup**.
- `GetAccountExternalStorage` views a destination.
- `ListAccountExternalStorages` lists your destinations.
- `UpdateAccountExternalStorage` changes a destination's display name.
- `DeregisterAccountExternalStorage` deletes a destination.

A custom IAM policy allows them on `Resource: "*"`.